Minutes Conversation Memory, a Claude marketplace plugin that records and transcribes meetings locally, leaves restricted meetings out of the results it returns to AI agents by default. An agent can get explicit access to such a meeting only when three things are in place: a trusted launch policy, a request made for that individual call, and a durable audit record.